# Subagents in Claude Code 2.1.198

Claude Code is Anthropic's agentic coding tool for the terminal and IDE. A subagent is an agent that another Claude agent launches to carry out a delegated task. Version 2.1.198 changed how subagents run, which settings they take on, whose messages they follow and how users manage them.

**Where they run.** Background execution became the default for subagents in this release, after a period as a gradual rollout. Claude continues with its own work while a subagent runs and receives a notification when the subagent finishes. The same version also made Claude in Chrome generally available.

**What they inherit.** The built-in Explore agent had been running on haiku. From 2.1.198 it took on the main session's model, with opus as the cap. Subagents also began to inherit the session's extended thinking configuration, and so did context compaction. The changelog says this improves output quality on delegated tasks.

**Whose word counts.** A subagent came to treat a message from the agent that launched it as normal task direction. Approval is a separate matter. An agent's message is still never treated as the user's approval, so the launching agent can direct the task but cannot give consent on the user's behalf.

**How they are managed.** The `/agents` wizard was removed. Two routes remain for creating or managing subagents: asking Claude to do it, or editing the `.claude/agents/` directory directly.